Two requests reach the developer of a crossword clue generator on the same morning. A teammate writing tests wants the complete text of a Claude API reply, and another wants only the unparsed value of the reply's identifier. The app uses the Anthropic Go SDK.

Each need has its own call, and both return raw JSON as a string. `RawJSON()` on the response struct covers the entire response. `Raw()` on a single entry of the struct's `JSON` field covers one property that the struct defines.

```go
// message is the result of client.Messages.New()
whole := message.RawJSON()   // the full response
id := message.JSON.ID.Raw()  // one property that the struct defines
```

The test author takes `whole`, and the other teammate takes `id`. A property that the struct doesn't define is read another way, through `message.JSON.ExtraFields["my_field"].Raw()`, with the property's name as the key.